**Q: A `claude_code_credential_revoked` event in the Compliance API names one `credential_type`. So only that kind of credential got revoked, right?**

That inference isn't safe. In the Claude Compliance API feed (`GET /v1/compliance/activities`), `credential_type` describes the target of the revocation alone. Subject-targeted revocations cascade to every Claude Code credential delegated from the target, whatever kind those credentials are, and the field doesn't list what the cascade reached.

The field is required and takes one of five values:

- `agent_proxy_key`
- `runner_pool_key`
- `runner_token`
- `session_token`
- `unspecified`

It gives the target's kind when that is known. For a revocation submitted as a pasted credential, the kind is best-effort and may be inaccurate.